Lena's grading script needs a verdict in fixed fields, but her Claude API agent occasionally replies in plain prose, and her loop has no rule for what happens next. The Python `run_task()` loop in the Claude Cookbook's latency optimization guide has one.

A task finishes when the model calls a terminal tool, meaning a tool that records the answer. If a reply contains no tool call, the loop sends one reminder. A second reply without a tool call ends the task with nothing recorded.

```python
uses = [b for b in m.content if b.type == "tool_use"]
recorder = next((b for b in uses if desk_agent.is_terminal(b.name)), None)
if recorder or (nudged and not uses):
    break
if not uses:
    nudged = True
    reminder = {"type": "text", "text": desk_agent.NUDGE_MESSAGE}
    history.append({"role": "user", "content": [reminder]})
    continue
```

`nudged` starts as `False`, and `desk_agent` is the notebook's helper module. Lena then grades `recorder.input`.